To estimate how much space one tool result can take up when you run Claude Managed Agents on your own server, use 8 MiB as the upper bound. Output from Model Context Protocol (MCP) tools is stored up to that size and no further, because larger responses are refused and the model reads an error. The 8 MiB figure is the storage ceiling for an MCP tool result, and the MCP server settings let you go lower with `mcp.max_result_bytes`.